**What does `login_scopes` affect, in full? I inherited a self-hosted Claude Managed Agents config and don't want to edit it blindly.**

It affects two things: the token's audience and its renewal. The field sits in the issuer entry, the block under `auth.issuers` that describes your identity provider.

For audience, it lists the scopes that the provider needs to issue a token whose `aud` claim is among the entry's `audiences`. With `audiences: [api://cma-server]`, the scopes have to produce a token for `api://cma-server`.

For renewal, `offline_access` is the switch. Without it, a developer runs `cma-server-admin login` again when the token expires. With it, the `ant` CLI renews the token:

```yaml
login_scopes: [openid, cma-server.access, offline_access]
```

The scope `cma-server.access` is an example, so keep whichever scopes your provider requires.